**Q: How does an agent actually get at a memory store? I assumed it was read-only reference material.**

It's readable and writable. With the Claude API's beta memory stores, you attach a store to a session via `resources[]`. That attachment mounts the store as a directory, and the agent can both read what is in the directory and write to it.

The store itself is a named container for agent memories that is scoped to a workspace. So there are two pieces: the `memory_store`, which lives in the workspace, and the session's `resources[]`, which is the route by which the agent sees that store as a directory.